**The work poller in Managed Agents self-hosted sandboxes**

Claude Managed Agents (beta, header `managed-agents-2026-04-01`, on the Claude API and Claude Platform on AWS) can run sessions in a `self_hosted` environment, where your own workers take work items from the environment's queue. The Python, TypeScript and Go SDKs include a helper for the queue side of that job: `work.poller()` in Python, `new WorkPoller()` in TypeScript and `environments.NewWorkPoller()` in Go. It polls the queue and hands each claimed session to your code.

Three options shape how it polls.

*Waiting within one poll.* `block_ms` (TypeScript `blockMs`, Go `BlockMs`) is the number of milliseconds that a single poll holds on for work before it returns. Valid values run from 1 to 999. With no setting, the poller performs a 999ms long-poll. The helper issues the next poll automatically, so this value limits one poll and you write no repeat logic for it.

*Not waiting at all.* A null value turns the long-poll into a non-blocking check. Each language spells it differently: `None` in Python, `null` in TypeScript and `param.Null[int64]()` in Go. Zero lies outside the permitted range, so it is not the way to ask for this.

*Finishing on an empty queue.* `drain` (Go `Drain`) decides what an empty queue means. When it is on, the poller stops polling once nothing is left. Otherwise it keeps waiting for new work.

A fourth option deals with stranded items. `reclaim_older_than_ms` (TypeScript `reclaimOlderThanMs`, Go `ReclaimOlderThanMs`) takes a number of milliseconds, and work items that were claimed but never acknowledged within that window are reclaimed.